Amara wrote a cleanup skill for Claude Code and placed its safety check in the skill's own frontmatter, so the two would travel together. In testing, the skill's load-time shell commands ran unchecked the first time she used it in a new session.

Those load-time commands are injected commands, and the hook event that checks them is `PreSkillShellCommand` (Claude Code v2.1.332 or later). Frontmatter is the wrong home for a hook that must block them. A skill's injected commands run without the hooks in its own frontmatter on its first load in a session, and also on loads inside a subagent. For a forked skill, they run without the hooks in its own frontmatter or in its subagent's definition.

Amara should move the hook into a settings file, such as managed settings, or ship it in a plugin.